**Someone told me zero data retention applies across the whole Claude API, GitHub-connected managed agents included. True?**

No. GitHub access in Claude Managed Agents, a beta capability, is not eligible for zero data retention (ZDR). One exception exists: self-hosted Managed Agents under Legacy ZDR. Outside that arrangement, ZDR doesn't cover it. Sessions are stateful resources, and their transcripts persist until you delete them.

HIPAA is tracked separately, and the status there is also not eligible. That ineligibility applies to all Managed Agents sub-features, GitHub access among them. The self-hosted Legacy ZDR exception concerns ZDR only and doesn't change the HIPAA status.